**Why sources with non-overlapping windows are not joined**

Joining two sources that cover different periods yields mismatches that the join itself manufactured. Stale exports are regarded as the ordinary way this goes wrong in a plant, so the Claude for Manufacturing plugin checks for them up front. The user sees when each source was last refreshed and which window it covers, ahead of any join or number. If the windows lack meaningful overlap, the join is refused. This is the Freshness check, the second workflow step of the data-consolidate skill.